Elena led a team that was comparing how Claude Code handled the same tasks across machines, and she wanted the very large context window switched off so that nobody's runs used it. One developer said it would not matter for him because he used Opus 4.6 in fast mode.

It did matter as of Claude Code 2.1.50 (February 20, 2026). That release gave Opus 4.6 (fast mode) the full 1M context window, the context window being the amount of material the model can hold in a conversation. The same release added the switch Elena needed: the `CLAUDE_CODE_DISABLE_1M_CONTEXT` environment variable, which disables 1M context window support. She asked the whole team, including the fast mode user, to set `CLAUDE_CODE_DISABLE_1M_CONTEXT` in their environment for the comparison runs.